Everything at a regional brewery runs through Amazon Bedrock, so its engineer wants the new agent there too. It will update beer listings on distributors' web portals, and he has penciled in Claude Fable 5.2.

The browser use tool (`browser_toolset_20260801`) fits the task, since it lets Claude navigate and act on pages in a browser the brewery operates. The model choice needs a second look. On Amazon Bedrock, the tool works through the Messages API with Claude Opus 4.8, Opus 5, Opus 5.5, Sonnet 5, Sonnet 5.5, Haiku 5.5, Fable 5, Fable 5.1, Mythos 5 and Mythos 5.1.

Claude Fable 5.2 isn't among them, and neither are Claude Opus 5.6, Sonnet 5.6 or Mythos 5.2, although all four support the tool on the Claude API. Claude Fable 5.1 is an option on this platform. Amazon Bedrock (bedrock-runtime) is listed separately, and its list does include those four models.